**Extra minutes at the start, missing minutes at the end**

A request for 10:43 to 15:43 UTC in hourly buckets gains 43 minutes at the front and loses 43 at the back, yielding Claude usage from 10:00 until 15:00. Both timestamps slide earlier, to the UTC boundary of the chosen bucket, and a request without buckets has them slide to the hour. This is the rounding that the beta Usage and Cost Analytics API applies to `starting_at` and `ending_at`, here under `time_bucket_width=1h`.